**I've pointed `certificates.caSecret` at the new CA's Secret. What makes the tunnel issue a certificate from it? Some of our clusters use Argo CD.**

Running setup does. For a Claude Enterprise MCP tunnel with a certificate authority (CA) and key you supplied, upgrade with `setup.force=true`, staying on the chart version and digest from your records:

```bash
helm upgrade mcp-tunnel \
  oci://us-docker.pkg.dev/anthropic-public-registry/charts/tunnel:<chart-version>@<chart-digest> \
  -n mcp-tunnel \
  -f values.yaml \
  --set setup.force=true
```

Do it in each cluster, using your install's name if it isn't `mcp-tunnel`. The Argo CD clusters take a different route: set `setup.skip: false`, run a single full sync, and then return the value to `true`. An Owner should already have added the new CA to the tunnel before this step.